**How do I make leftover scripts end?**

*Managed Agents, async tools. Scripts still open, I want them gone. How?*

Interrupt the agent. In a Claude Managed Agents session with async tools (the product is in beta), an interrupt is the way to end scripts that are still open. Two situations call for it. One is a session whose status remains `running` after a `session.error` event, which is normal while scripts are open. The other is a `model_request_failed_error` caused by the Messages API refusing async tools for the thread's model or for your organization. There the interrupt comes first, and a new session follows: one without async tools or, if the model caused the refusal, one with a supported model.